**My colleague says thinking titles cover "all models" on Bedrock, but I've seen a specific model list for Bedrock too. Which of us is right?**

You both are, because Amazon Bedrock has two availability entries for thinking titles, the short status lines Claude streams while it reasons. The entry named Amazon Bedrock is beta on the Messages API for "All models". A second entry, Amazon Bedrock (`bedrock-runtime`), is also beta on the Messages API, but for a named list of Fable, Mythos, Opus, Sonnet and Haiku models.

The `bedrock-runtime` entry carries a warning as well: Claude 4.6 and earlier models might reject the `thinking-display-titles-2026-12-01` beta header with a 400 error. If that happens, leave the header out and choose a display value other than `"titles"`. Work out which of the two entries your code uses before settling the argument for your own app.